**A Claude Code command that reached cloud platforms in 2.1.251**

People running Claude Code on Claude Platform on AWS, Foundry, Vertex AI, or Bedrock gained access to a slash command on August 28, 2026, through version 2.1.251. Those who had telemetry disabled gained it in the same update. The command whose availability widened to these four platforms and to telemetry-off use was `/radio`.